A brewery's batch-logging agent, which clicks through a desktop fermentation program, works fine with Claude Opus 5.5 on Amazon Bedrock. Its developer copies the request into a quick script against the Claude API and receives a 400. Trying Claude Sonnet 5.5 changes nothing.

The cause is the computer use tool version. Computer use lets Claude operate a desktop through screenshots, mouse and keyboard, and the request declares the earlier form, `computer_20251124`. For Claude Opus 5.5 and Claude Sonnet 5.5, Bedrock still accepts that form, but the Claude API and Google Cloud reject it with a 400 and accept only the computer toolset.

The script needs this entry, with no `name`, no display dimensions and no beta header:

```json
{"type": "computer_toolset_20260801"}
```

Each `tool_result` sent back must then echo `"toolset_name": "computer"`.